Tracing where a setting on `#fleet-news` comes from, a car-rental group's developer finds that the channel names a workspace as its origin. Fetching that workspace fails, and he suspects a dangling reference.

The reference is behaving as designed. `#fleet-news` is shared with the company's whole Slack Enterprise Grid, the grouping of several workspaces under one company, and it is stored under the Grid's ID. In the Claude Tag API, a beta for Claude Enterprise organizations only, such a channel inherits any settings that an owner stored on the Grid itself. The setting's source names them as a `slack_workspace`, but Get Slack Workspace returns `404` for that source's ID, since the Grid isn't a resource of the API.

Those Grid-level settings are found in claude.ai. His tracing tool should handle this `404` by pointing the reader there rather than reporting corrupt data.